# The three types of Claude limit reset

A limit reset is an offer that Anthropic gives occasionally to eligible Claude plans. Using one restores usage, and the type of reset shown on the offer determines which usage comes back. There are three types: the five-hour reset, the weekly reset and the Fable limit reset.

**Five-hour reset.** This type acts on the five-hour session limit. The session limit returns to full right away.

**Weekly reset.** This type acts on the weekly usage limit, which likewise goes back to full right away.

**Fable limit reset.** This type treats weekly usage differently depending on the model it was spent on. The account gets back the weekly usage that it spent on Fable models, while weekly usage spent on other models stays where it is. The five-hour limit is handled without that distinction. If the account has a five-hour limit, the Fable limit reset refills it completely, and the refill covers usage spent on other models too.

| Type of reset | What it restores |
|---|---|
| Five-hour reset | The five-hour session limit, to full |
| Weekly reset | The weekly usage limit, to full |
| Fable limit reset | Weekly usage spent on Fable models, plus the whole five-hour limit if the account has one |

None of these offers moves the weekly schedule. After a person uses a reset, the weekly limits still reset on their usual day and time.